The launch tracker says every task is on time. The marketing channel says otherwise: yesterday the copywriter mentioned that the landing page text would be two days late. Sofia, the campaign manager, catches these mismatches by keeping both windows open side by side each morning.

A routine in Claude Tag can do that comparison. A routine is recurring work that Claude runs on a schedule, and it runs with the tools connected to its channel. Claude can therefore compare sources, such as a tracker against the channel's conversation, and post only what needs someone's attention.

With the tracker connected to the channel, Sofia writes one message asking Claude to compare it each morning with what was said the day before, and to post only the items where the conversation shows a slip that the tracker has missed.